In the `400` error `MCP server URL host "{host}" is not allowed`, the host is one that self-hosted Claude Managed Agents couldn't find on its allowlist of Model Context Protocol (MCP) servers when you saved an agent. To clear it, add the exact hostname to `mcp.allowed_hostnames` in the settings file, apply the change, and then save the agent again.

```yaml
mcp:
  allowed_hostnames:
    - mcp.example.com
```

When other services run on the same host, write the entry with its port, as in `mcp.example.com:443`.